**The fingerprint prompt when installing Claude Code on Fedora or RHEL**

The first time `sudo dnf install claude-code` runs, dnf downloads the Claude Code signing key and prompts for approval. Compare the displayed fingerprint with `31DD DE24 DDFA B679 F42D 7BD2 BAA9 29FF 1A7E CACE` before saying yes. The key's location and the channel come from a repository definition like this one for `latest`:

```ini
[claude-code]
name=Claude Code
baseurl=https://downloads.claude.ai/claude-code/rpm/latest
enabled=1
gpgcheck=1
gpgkey=https://downloads.claude.ai/keys/claude-code.asc
```

Ending `baseurl` in `rpm/stable` selects the stable channel. The definition is saved as `/etc/yum.repos.d/claude-code.repo`.